For accounts in QuickBooks client books, Claude has tools named for creating, getting, searching, updating and balances: `accounts_create`, `accounts_get`, `accounts_search`, `accounts_update` and `accounts_balances`. For attachments, the tool names cover uploading, linking, searching and deleting: `attachments_begin_upload`, `attachments_upload`, `attachments_link`, `attachments_search` and `attachments_delete`. All ten appear in the tool list of the Intuit Accountant Suite connector, made for accounting and bookkeeping firms.